**How far Claude Code guards a Windows home folder against deletion**

A deletion of the home folder hidden in a script, passed through `bash -c`, or run in PowerShell was not covered by the Windows safeguard that Claude Code added in version 2.1.348 (December 15, 2026). The one case it refused was an `rm` aimed at the home folder and written straight into a Git Bash command. That limited protection is the Windows `rm` check for the home folder.